**What does Claude do with itself while my six-minute build runs?**

I'm new to async tools on the Claude Messages API, using `claude-opus-5-6`. I answer the build call with a "still running" result. If Claude has no other work, does it just spin?

**Answer:** That gap is what the wait tool fills. You declare it in `tools` with type `wait_20261101`, and Claude calls it when it has nothing else to do or say until a running call's result arrives. Without it, Claude would have only two options: check on the build over and over, or end its turn with nothing to say. Your application answers the wait call, so the waiting itself happens on your side. Async tools work on Claude Opus 4.8 and newer models and need no beta header of their own.